Zero data retention (ZDR) doesn't cover async tools in Claude Managed Agents, the beta feature that lets an agent respond while its tool calls run. The status is "Not eligible", with one exception: self-hosted Managed Agents under Legacy ZDR. A Managed Agents session is a stateful resource, and the transcript of a session stays stored until you delete it.